After a week of demos on a disposable virtual machine, a small travel agency's developer wants to point his desktop agent at a real workstation, where it will read supplier emails and booking pages.

Before he does, he should account for a risk of the beta computer toolset (`computer_toolset_20260801`) in the Anthropic Python SDK. What is on the screen steers the model, `claude-sonnet-5-6` in his agent. A page, a document or a message can try to make it type into the wrong window or trigger consequential actions.

Three steps come before running a driver against anything but a throwaway machine. First, he isolates the desktop in one container or VM per session. Second, he gates consequential actions with `confirm`, the callback asked before each call. Third, he treats the screen as untrusted, never executing, storing as trusted or forwarding its contents unchecked.